A founder is setting next year's roadmap and wants to hear where a builder of agent products thinks the models are going before she commits her small team.

Kay Zhu, co-founder and CTO of Genspark, named three directions for model capability in 2026. The first is effectively infinite context, built through scaffolding around the model, meaning supporting software outside the model itself. The second is long-horizon agents that can run on complex tasks for hours or days instead of minutes. The third is orchestration models capable of driving fleets of sub-agents in parallel.

These are Zhu's expectations, not shipped features. Anthropic's customer story says that they shape what Genspark is building next, and that the company had internal experiments running against each of the three when the story was written.